The values `2026-10-21` and `managed-agents-2026-04-01` appear in the example curl request that updates a Claude Managed Agents memory store (a container for agent memories) on Amazon Bedrock, a beta operation. The date `2026-10-21` is sent in `anthropic-version`, an optional string header. The value `managed-agents-2026-04-01` is sent in `anthropic-beta`, an optional header typed as an array of AnthropicBeta values.

```bash
-H 'anthropic-version: 2026-10-21' \
-H 'anthropic-beta: managed-agents-2026-04-01'
```